Jun keeps a deploy command in a personal folder and wants his Claude Code plugin to use it. His first try declares a path like `../shared-utils`, and Claude Code rejects it. He then puts a symlink at `./commands/deploy.md` so the path looks local, and that fails too:

```text
commands path escapes plugin directory: ./commands/deploy.md — it resolves to /home/user/shared/deploy.md, outside the plugin directory
```

Claude Code rejects both cases: a component path that points outside the plugin as written, and a symlink that leads outside the plugin and isn't one the marketplace symlink rules allow. For a symlink, the message also names where the path resolves, which shows Jun the real location. Before v2.1.257, the check on declared paths looked only at spelling and didn't follow symlinks. His fix is to replace the symlink with a copy of what it points to.